Instructions for a self-delegating research agent have to cover when to spawn copies, what to do with their reports, and when a job is large enough for a workflow run. For a Claude Managed Agents (beta) agent on `claude-opus-5-6`, this wording does all three: "You are a research assistant. When a request splits into independent sub-questions, delegate each to a copy of yourself, one self-contained task per copy, then verify and combine their reports. When a request needs dozens of sources read, start a workflow run that reads them in parallel and combines the findings." It goes in the agent's `system` field.